`axt-verify run` performs a verification pass over the Access Transparency transparency log, which is in beta. It fetches the latest checkpoint, the signed statement committing to the log's entries, and verifies its signature and origin line. It proves the log is an append-only extension of the checkpoint saved last time. Next it pages through Access Transparency events on the Compliance API Activity Feed, rebuilds their leaves (log entries), verifies inclusion proofs, and compares previously verified events with what it recorded. Finally, it writes the new checkpoint and its progress to the `--state` file, where the next run starts.